**What changes when an ordinary C# request gains compaction**

Two properties, one namespace and one call path separate a plain Claude request from one with compaction (beta) switched on. `Model`, `MaxTokens` and `Messages` are still set. The file imports the beta types of the Anthropic C# SDK, whose request class is still spelled `MessageCreateParams`. The call moves to the beta client path and returns a `BetaMessage`. The added properties are `Betas`, which names the beta, and `ContextManagement`, which lists the edit `BetaCompact20260112Edit`.

```csharp
using Anthropic.Models.Beta.Messages;

BetaMessage resp = await client.Beta.Messages.Create(new MessageCreateParams
{
    Model = "claude-opus-5-6",
    MaxTokens = 16000,
    Messages = messages,
    Betas = ["compact-2026-01-12"],
    ContextManagement = new BetaContextManagementConfig { Edits = [new BetaCompact20260112Edit()] },
});
```